**`claude agents --json` and `--json --all`**

With the `--json` flag, the Claude Code command `claude agents` prints the active sessions as a JSON array intended for scripting. Adding `--all` after `--json` widens the array to include background sessions that have completed. Without `--json`, `claude agents` opens agent view, where parallel background sessions are monitored and dispatched from an interactive terminal.

```bash
claude agents --json
claude agents --json --all
```